Checking what already exists should happen ahead of review for every new design pattern. To make that check repeatable in Claude Cowork, a designer asks Claude to save the pattern consistency audit as a skill that accepts a pattern name, swapped on each run. The skill searches Figma, the codebase and Amplitude, then writes a side-by-side of the instances with a reuse recommendation to `Design-system/Audits/<pattern>.md`. The designer saves this custom skill as `/pattern-audit`.